An iOS app that embeds a Zoom webinar can let users ask questions and let a host or panelist list them. Asking is done with `askQuestion(_, isAnonymous:)`, and the host or panelist retrieves the list with `getAllQuestionList()`. According to the Meeting SDK webinars reference in the Zoom plugin for Claude, both methods are called on the Q&A controller that `meetingService.getWebinarQAController()` returns.

```swift
let qaController = meetingService.getWebinarQAController()

// Get questions (host/panelist)
let questions = qaController?.getAllQuestionList()
```